A freelance product illustrator builds 3D scenes for catalog shots and already uses Claude for other work. She wonders whether there is a way to ask about her 3D software's scripting layer in ordinary sentences, without writing code first.

The Claude marketplace on claude.com has a plugin for this, named Blender, at claude.com/marketplace/plugins/blender. Its one-line description reads: "Natural language interface with the Python API and documentation." The Python API is the programming interface that Blender exposes to Python code, and a natural language interface means she works with it through everyday wording.

To get started, she opens the listing page and uses its "Add to Claude" link, which opens in a new tab. The listing also says that an add-on is required to use the MCP Server, with instructions at https://lab.blender.org/mcp-server/#addon.